**Walkthrough: what the data handling terms say about a basic Claude request**

This Python SDK call sends one user message to Claude Opus 5.6 (`claude-opus-5-6`) through the Messages API, Claude Platform's interface for direct model prompting:

```python
import anthropic

message = anthropic.Anthropic().messages.create(
    model="claude-opus-5-6",
    max_tokens=1024,
    messages=[{"role": "user", "content": "Suggest a name for a hiking app."}],
)
print(message)
```

Anthropic publishes data handling terms for this API, and they can be read against the call in four steps.

**The endpoint.** The terms name one applicable endpoint, `/v1/messages`. Requests to it are eligible for zero data retention, abbreviated ZDR, subject to restrictions that apply to Covered Models.

**The kind of call.** The ZDR entry describes what it covers as "Standard API calls for generating Claude responses." The Covered Models restrictions accompany that description.

**The `model` argument.** Availability puts no limit on this value, since every Claude model is available through the Messages API. ZDR eligibility is worded less broadly. Covered Models is Anthropic's name for a group of models with ZDR restrictions, so a model being available does not establish that its ZDR eligibility is unrestricted. Changing the `model` string can therefore leave availability untouched while reopening the ZDR question.

**The second program.** HIPAA readiness appears next to ZDR in the availability listing, and the Messages API is eligible under both. The two statuses differ in one respect: the Covered Models restriction is attached to the ZDR status, and the HIPAA status does not carry it.